**Q: I send the same long list of tool definitions to the Claude API with every request. Do I have to mark each tool to make that cheaper?**

One mark covers the list. With prompt caching, the API stores the prefix of your request, meaning the part up to a cache point that you mark, and reading that prefix again costs far less. Put `cache_control` on the last tool and the whole list is cached. In Python, with your definitions in `TOOLS`:

```python
TOOLS[-1]["cache_control"] = {"type": "ephemeral"}
```

Keep the definitions stable afterward, because changing any tool definition loses the whole cache. On Claude Sonnet 5, the prefix must also reach at least 1,024 tokens, or nothing is cached and no error appears.